**I'm new to Claude's browser use tool. If I add it without any settings, does Claude get every action it has?**

Almost. Each member (individual tool) of `browser_toolset_20260801` has an `enabled` setting under `configs` that determines whether the member is offered to Claude. Its default is `true`, which gives Claude 27 members out of the box. Four optional members default to `false`: `file_upload`, `javascript_exec`, `read_console`, and `read_network`.

To offer one of those four, set `enabled` to `true` under its name:

```json
{
  "type": "browser_toolset_20260801",
  "configs": {
    "read_network": { "enabled": true }
  }
}
```

The same field works in reverse: `"enabled": false` withholds a member that would otherwise be on.